**The Zoom plugin's REST API skill only links meeting docs, and its GraphQL material is for a stable API, correct?**

Neither part is correct. The `build-zoom-rest-api-app` skill, found in the Zoom plugin of Anthropic's knowledge-work-plugins repository, links reference material on several topics. Meetings covers meeting CRUD, types and settings. Users covers provisioning and management, and Recordings covers cloud recording access and download. AI Services holds the Scribe endpoint inventory and the current AI Services path surface. GraphQL Queries is linked as well, but the skill describes it as an alternative query API and marks it as beta.